**I figured that if my WorktreeRemove script misses the directory or errors out, Claude Code finishes the job with git. True?**

No. Once a `WorktreeRemove` hook is handling a worktree from your `WorktreeCreate` hook, Claude Code has no git fallback. The outcomes are:

* **Exit 0, directory still present:** removing it is up to you.
* **Non-zero exit, directory at `worktree_path` still present:** the removal fails and the worktree remains on disk.
* **Non-zero exit, directory already deleted:** Claude Code counts the worktree as removed.

So a non-zero exit code by itself isn't a failed removal; what decides it is whether the directory that `worktree_path` names still exists after the hook finishes.